Knowledge and docs and go-to-market are two categories of Claude Tag connector, and read access is recommended for both. Knowledge and docs tools, such as Google Drive, Notion, and Confluence, give Claude answers grounded in design docs, runbooks, and prior decisions. Go-to-market tools, such as HubSpot, Gong, and Salesforce, give Claude pipeline and customer state for account questions.